# Timeline: AI Agent Adoption as Traced in The 2026 State of AI Agents Report

**The 12 months before the report.** Agentic coding grew over this period, according to Anthropic, which is why it found the survey's coding result unsurprising.

**The several months before the report.** Anthropic's foreword said AI agents moved in this span from experimental technology to infrastructure that enterprises use in production. It set agents apart from traditional software, which waits for human input. Agents instead reason through problems, make decisions and act autonomously, on work that runs from multi-step coding workflows to cross-functional business processes.

**Late 2025.** Anthropic and the research firm Material surveyed technical leaders about adoption at that point. Nearly 90% of the organizations surveyed used AI to assist with coding. Agents were deployed for multi-stage workflows at 57% of organizations, and within that group were 16% of organizations that had reached cross-functional processes spanning multiple teams.

**2026, as planned by respondents.** The survey also asked about the future, and 81% of organizations planned to tackle more complex use cases in 2026. The report named two kinds: 39% were to develop agents for multi-step processes, and 29% were to deploy them for cross-functional projects. These 2026 figures are plans stated in late 2025, not measured outcomes.